**`/skill-doctor`**

`/skill-doctor` is a command that you run inside a Claude Code session. For each installed skill, it shows two things: what the skill costs in context, and how often Claude has invoked it. It is one of the Claude Code tools that help with building and checking a Claude plugin.

```
/skill-doctor
```